**An agent that fails every time it is restarted**

Priya runs a tutoring startup's overnight grading agent on Claude Managed Agents, a beta part of the Claude API. Her wrapper script resends the prompt whenever something goes wrong, and one night it resent the prompt again and again with no progress.

The session's event history explains why. She lists only the error events:

```
GET /v1/sessions/{session_id}/events?types[]=session.error
```

A `session.error` event reports a problem during session execution, and here its `error.type` is `billing_error`. That type means the calling organization or workspace cannot make model requests, because it is out of credits or has reached a spend limit. Retrying with the same credentials will not succeed. Priya has to resolve the billing state herself, so she changes the script to stop resending and alert her whenever `billing_error` appears.